Two candidate models are nearly tied on a subtitle-translation service that calls the Claude API. The grader is a third model, and it comes from the same family as one of the candidates, which edges ahead.

That slim lead deserves suspicion because of self-preference. An LLM judge from the same family as a model under test tends to favour outputs that resemble its own.

The first rule is to avoid using the exact model under test as its own judge. A same-family judge that is a different model satisfies that rule, but the tendency still applies to it. For close calls like this one, consider a judge from a different model family, or a small jury, meaning several judges scoring the same outputs. The developer re-judges the subtitles that way before choosing a model.